Nadia follows her desktop Claude Code session from her phone while commuting. Sometimes it goes quiet for no visible reason, sometimes she misses a brief error, and dead sessions linger in her list.

She is using Remote Control, where web and mobile clients attach to a Claude Code session. Version 2.1.224 (August 7, 2026) changed each of these behaviors:

- Attached web and mobile clients began showing compaction progress and the post-compaction boundary in place of a silent pause.
- Resets from `/clear` propagated to attached clients.
- Connection failures got a persistent indicator with details and a reconnect shortcut, where there had been only an 8-second toast.
- When a fresh session was created after compaction or `/resume`, the stale server session was archived and no longer left listed.

Nadia should update Claude Code to 2.1.224 or later.